**I'm new to Zoom's APIs and about to call some Number Management endpoints. I've heard I should look up the scopes for each operation separately. Is that really how it works?**

Yes. The Number Management reference in the Zoom plugin for Claude, found in Anthropic's `anthropics/knowledge-work-plugins` repository, notes that scope names are defined per operation and frequently use granular scope names. Its advice is to check the Zoom API Hub operation page for the exact scopes before implementation. The endpoint tables in `number-management.md` show the method, path, summary and operation ID, and they carry no scope column. If you plan to call both `listPhoneNumbers` and `updatePhoneNumberDetail`, look up each operation's API Hub page before writing code.